Human testers caught 13.6% of injected dangerous commands, while an automated check blocked 89% of the same commands, in an Anthropic study involving 1,053 paid testers working in a test environment. The automated check was Claude Code's auto mode, in which a separate model looks at higher-risk actions ahead of execution. The figures come from Anthropic's own study, and the company states alongside them that risk is lowered by auto mode but not eliminated.